# Runbook: pulling a tool and a leaked key out of live Claude conversations

Use this runbook when a Claude API harness that replays `thinking` blocks (preserved thinking) has an unsafe tool in `tools` or a secret in `system`. Normally a running conversation keeps the `system` and `tools` of its last successful request, and new versions go only to new conversations. The API's prefix check compares the history before each thinking block with what the block's `signature` recorded, and even reverting to an older version invalidates the newest thinking. The two cases below are exceptions that must reach running conversations.

**Case 1: an unsafe tool or instruction.** Leave the earlier request content alone and append the change: a `tool_removal` block for the tool, or a system message for the changed instruction.

**Case 2: a secret, injected text or personal data that must be deleted.** Appending does not help, because the text is still being sent.

1. Remove it from `system` and `tools`, in running conversations as well as new ones.
2. Delete every thinking block in those conversations, since any block can repeat the text and its contents cannot be read or edited. Setting `prefix_mismatch_behavior` to `"drop_block"` is insufficient because the blocks stay in stored history.
3. Save the result.

```python
THINKING = {"thinking", "redacted_thinking"}

def strip_and_save(conv, store):
    for msg in conv.messages:
        if isinstance(msg["content"], list):
            msg["content"] = [b for b in msg["content"]
                              if b["type"] not in THINKING]
    conv.stripped = True
    store.save(conv)
```

The final line of this Python helper matters for any strip, including one that recovers from a prefix-check 400. A strip must be deterministic and recorded. If it touches only the retried request, the next turn reloads the refused blocks from storage, and every remaining turn fails the same way.